# Troubleshooting auto-connect for a Claude connector

These entries are for developers whose MCP connector supports Enterprise Managed Auth (EMA), which Claude calls auto-connect and offers on Team and Enterprise plans. With EMA, Claude trades a signed identity assertion for an access token at your authorization server. A workspace is a customer's tenant in your product.

**Claude's setup shows no Connect button.**
The button starts express admin setup, where an administrator approves one consent screen. Claude shows it when `scopes_supported` in your authorization server metadata includes `ema_issuer:manage`, the scope that permits turning on EMA and setting the trusted issuer for a single workspace. If you'd rather keep the scope out of your metadata, write to `mcp-review@anthropic.com` and ask to have your listing marked instead.

**A valid assertion from a customer's identity provider matches no account.**
Check which claims your lookup uses. An identity provider-issued assertion identifies the user by the combination of `iss` and `sub`. Under the ID-JAG format, that `sub` has to be the same subject your product gets when the user signs in through SSO.

**An administrator's connection test fails without a clear reason.**
When the assertion is valid but the user isn't a workspace member or holds no seat, the error to return is `access_denied`, as in ID-JAG section 4.4.3. This applies to Claude-issued and identity provider-issued assertions alike. State the cause in `error_description`, because administrators read it while testing the connection:

```json
{"error": "access_denied", "error_description": "The user has no seat in this workspace."}
```

**Okta customers have to build a custom Okta app.**
Cross App Access (XAA) may not be enabled for your product. If you have an app in the Okta Integration Network, work with Okta to turn on XAA for it. Until then, customers need a custom app.